**Why one ID is not enough**

Tomás, a platform engineer at a dental-software company, keeps a spreadsheet of the stored logins his agents use. He wrote down only each login's own ID, and his cleanup script cannot build a valid URL from that column alone.

The Claude API's beta Delete a Credential endpoint takes two path parameters, both strings:

- `vault_id` identifies the vault that contains the credential.
- `credential_id` uniquely identifies the credential to delete.

They slot into the route `DELETE /v1/vaults/{vault_id}/credentials/{credential_id}`. Tomás adds a second column recording which vault each credential lives in, and his script then builds the URL like this:

```bash
https://api.anthropic.com/v1/vaults/$VAULT_ID/credentials/$CREDENTIAL_ID
```

Both values belong in the path of the request, with the vault first and the credential second.